**Q: I've built plenty of models and I want to know how granular the forecast write-up gets in the initiating-coverage skill. How is it organized?**

Task 5 (Report Assembly) of the initiating-coverage skill, in the equity-research plugin of anthropics/financial-services, splits Projection Assumptions into three parts: revenue by product (1,000-1,500 words), geographic revenue (500-800 words) and other key assumptions (500-700 words).

The product template repeats for each major product category. It states a CAGR (compound annual growth rate), gives 8-12 detailed points with quantified drivers, sets year-by-year growth assumptions for 2025E, 2026E and 2027-2029E ("E" means estimate), and names key risks. The geographic template repeats for each major region, with a CAGR and 6-8 detailed points.